Every GET helper in a moving company's dispatch codebase is wrapped in a memoizer that ignores response headers. Since the log checker adopted that helper, its newest events sometimes appear to fall beyond the end of the log.

The memoized response is a checkpoint: the signed statement of size and root hash from `GET /v1/compliance/transparency_log/checkpoint`, in the beta transparency log for Access Transparency (Compliance API). A new one is published whenever the log grows. Never cache it. A stale copy hides the log's current size, so newly served Access Transparency events look uncovered.

The headers say the same thing. Checkpoints arrive with `Cache-Control: private, no-store`, and so do proofs, keys, partial tiles and errors, so all of these should bypass the memoizer. Saving the last verified checkpoint as a baseline is a separate practice and stays in place; the latest one is requested fresh.